`max_tokens` goes by a different spelling in several Claude SDKs. PHP writes `maxTokens`, Java uses `.maxTokens()`, and both C# and Go use `MaxTokens`. The spelling is worth knowing on Claude Models on Google Cloud (Google managed), where a turn that uses prompt caching with Resumable Messages (beta) must keep this setting fixed when it runs through the Python, Go, Java, or PHP SDK. C# shares its spelling with Go but is not one of those four SDKs.